**Picking a Claude Tag connection type from your setup**

Start from who checks what. If a vendor such as Salesforce handed you a private key for signing assertions, use the OAuth 2.0 JWT bearer credential type. When a service of yours will inspect Claude's identity token each time a request comes in, connect a gateway. In the remaining case, where you operate the server that issues access tokens for your APIs, choose the Claude Tag connection that the console calls **Authorization server**.